A security operations lead sees that a file uploaded to a Claude chat shows a sensitivity marking, and she asks whether she can cite it as settled evidence of the file's classification. She should not. The marking comes from `purview_sensitivity_labels`, the field in the Claude Compliance API's chat file metadata that gives the Microsoft Purview sensitivity labels a file had when it was uploaded.

Those values come from unsigned text inside the file itself, with no signature to vouch for them. For that reason they are a signal to alert on and not proof of how the file is classified. She can use the field to raise an alert for her team to look at, while keeping it out of any statement that treats the classification as proven.